After a competitor lost its only resin supplier, the procurement chief at a toy manufacturer wonders where his own company is equally exposed. He has a small team and wants to know which weak points deserve attention first.

Optilogic, available to Claude through the Claude Marketplace, says in its listing that it scores risk across a supply chain network. The areas it names are single-source dependencies, demand/facility/supplier concentration, geographic exposure, capacity, and transport-time risk. A single-source dependency is an item that comes from only one supplier, which is the failure that worried him. The stated purpose of the scoring is "so you know where to focus before a disruption," so it speaks to his need to set priorities in advance. Using it requires a free or paid Optilogic account, and he is redirected to Optilogic to sign in and authorize access.